**Q: Claude Code used to show an approval card when Claude published an artifact from a symlinked path. Now the publish is simply refused. Did something break?**

Nothing broke. Claude Code 2.1.361 (January 6, 2027) changed the Artifact tool to refuse a publish through a symbolic link, which is a path that points to a file or folder somewhere else. Along with the refusal, the tool tells Claude to retry from the real path.

Previously the tool asked on a card, but remote sessions can't always approve that card. You shouldn't expect an approval step for this case anymore: the way forward is a publish from the real path instead of the link.